`keenable-deep-research` is one of two skills in the Keenable plugin for Claude. It runs web research across multiple sources with Keenable and then synthesizes the findings into an answer with citations. The plugin's marketplace listing names the work it is meant for: literature reviews, market and competitor analyses, due diligence, and detailed comparisons that a single search can't cover.